Noor inherited a shell script that sizes prompts through Amazon Bedrock, and her team now also uses Claude Platform on AWS. Since both run on AWS credentials, she planned to swap the hostname and leave everything else alone.

The two `count_tokens` calls do share AWS SigV4 signing, but more than the host changes:

| | Amazon Bedrock | Claude Platform on AWS |
|---|---|---|
| Host | `bedrock-mantle.$AWS_REGION.api.aws` | `aws-external-anthropic.$AWS_REGION.api.aws` |
| Signing name | `bedrock-mantle` | `aws-external-anthropic` |
| Path | `/anthropic/v1/messages/count_tokens` | `/v1/messages/count_tokens` |

To convert the script, Noor replaces the host, sets curl's option to `--aws-sigv4 "aws:amz:$AWS_REGION:aws-external-anthropic"`, and removes `/anthropic` from the path. She also adds `-H "anthropic-workspace-id: $ANTHROPIC_AWS_WORKSPACE_ID"`, a header that the Claude Platform on AWS call adds. Finally, the model ID loses its Bedrock prefix, changing from `anthropic.claude-opus-5-5` to `claude-opus-5-5`.